**I'm new to QuickDesign. Am I right that I just put the line of dialogue in the prompt, and there's no separate step to record a voice and sync the mouth?**

Yes, that is how the QuickDesign UGC video pipeline works. Seedance 2.0 reference-to-video (`seedance-2.0-r2v`) generates each segment's dialogue audio natively, matching the quoted speech in the prompt and lip-syncing it inside the segment. No separate text-to-speech (TTS) or lipsync step is needed. The pipeline's standard prompt skeleton shows where the speech goes, with `@Image1` standing for the reference image:

```
@Image1 in the same exact setting throughout.
<one-sentence action/state for this segment>.
He/She/The person says: "<verbatim quoted speech>".
No music score. No subtitles or on-screen text.
Vertical 9:16 format.
```

The `--generate-audio` option is on by default.